# Worked example: forking a conversation and continuing the fork (Claude Agent SDK, Python)

A user of a chat product built on the Claude Agent SDK asked for CLI tool names, got an answer, and now wants a second round without losing the first. The session management functions used here need `claude-agent-sdk` 0.1.51 or later.

**Step 1: fork.** A fork is a copy of a session's transcript under a new session ID. Reading both sessions shows that it begins with the same history as the session it came from.

```python
from claude_agent_sdk import fork_session, get_session_messages

fork = fork_session(source, directory=DEMO_DIR, title="Worktree CLI names (round 2)")

source_msgs = get_session_messages(source, directory=DEMO_DIR)
fork_msgs = get_session_messages(fork.session_id, directory=DEMO_DIR)
print(f"Source has {len(source_msgs)} messages, fork has {len(fork_msgs)}")
```

Here `source` is the original session ID and `DEMO_DIR` is the project directory. In Anthropic's cookbook demo, this printed `Source has 3 messages, fork has 3`.

**Step 2: resume.** Nothing is running yet, because the fork is just a transcript file. Setting `resume` on `ClaudeAgentOptions` to the fork's ID makes the agent load that history and carry on. The loop runs in a notebook cell or inside an `async` function.

```python
from claude_agent_sdk import ClaudeAgentOptions, ResultMessage, query

MODEL = "claude-haiku-5-5"

resume_opts = ClaudeAgentOptions(
    model=MODEL,
    cwd=DEMO_DIR,
    max_turns=1,
    allowed_tools=[],
    setting_sources=[],
    permission_mode="default",
    resume=fork.session_id,
)

async for msg in query(
    prompt="Those were okay. Give me three more names, but punnier.",
    options=resume_opts,
):
    if isinstance(msg, ResultMessage):
        print(msg.result)
```

**Step 3: check the original.** The first conversation is exactly as the user left it. Calling `list_sessions(directory=DEMO_DIR)` now returns the fork and the original as two rows, each with its own history.